**Q: We A/B test Claude Fable 5.1 and Claude Fable 5.2, and a user can land on either model from turn to turn. No errors so far, so the reasoning must survive both ways, right?**

It survives only one way, and the absence of errors hides that. When a conversation moves from Claude Fable 5.1 to Claude Fable 5.2, its reasoning is kept. When it moves back, the reasoning that Claude Fable 5.2 added is dropped, because Claude Fable 5.1 can't read Claude Fable 5.2's thinking blocks.

The Claude API drops those blocks without returning an error, so a clean error log proves nothing here. In your test, any Claude Fable 5.1 turn that follows a Claude Fable 5.2 turn runs without the thinking that Claude Fable 5.2 produced.